**`eager_input_streaming` replaces a beta header that the toolset refuses**

`eager_input_streaming: true` turns on fine-grained streaming for an individual user-defined tool in a Claude API request. It takes over from the `fine-grained-tool-streaming-2025-05-14` beta header whenever the request includes `computer_toolset_20260801`, the computer use toolset, because sending that header together with the toolset returns a 400 error. Set the field on each user-defined tool that needs fine-grained streaming. A tool left without it loses fine-grained streaming, and no error reports the change.